**Q: I want the Python library for the Claude API. I assumed the pip package would be named after Claude. What do I actually install?**

The package carries the company's name rather than the model's. The Anthropic SDK for Python, which gives Python applications access to the Claude API, is published on PyPI as `anthropic`. Install it with this command:

```sh
pip install anthropic
```

The same name is used in your code's import statement, where you bring in the `Anthropic` client class:

```python
from anthropic import Anthropic
```

Before installing, check that your environment runs Python 3.10 or later, which the SDK requires. If your project already uses a `0.x` release of the package, read the v1 migration guide when you upgrade.